"I added this recently, so why can't I find it?" On Claude Enterprise, two dates help answer that question: the day the organization added its key, and December 10, 2026. Content from the day the key was added might not be searchable yet. For an organization whose key predates December 10, 2026, the same holds for content added after setup and before that date. The absence might last just until the content's next update. These gaps are a possible effect of setting up customer-managed encryption keys (CMEK).